Ravi maintains a remote MCP server that scaffolds cloud environments. Midway through a tool call, it needs the engineer to pick a region and fill in settings. His form has a nine-hundred-entry dropdown and a homemade schema keyword, and it never appears for teammates working at claude.ai/code.

The feature he is using is MCP elicitation, the part of the Model Context Protocol that lets a server ask the person for input during a tool call. Claude builds the form from a schema that the server sends. Claude Code on the web has its own rules for these forms. On specification version 2026-07-28, Ravi should use only the field types, string formats, and schema keywords that the specification allows. He should also keep to 64 fields per form and 256 options in a choice. Claude Code on the web can refuse a form that breaks any one of these rules.